Which values does Terraform report back once a rule has been switched on for a workspace? Kwame, a consultant writing a handover document for a client's infrastructure team, needs to list what the team can read but not set.

For the `anthropic_federation_rule_workspace` resource in the Anthropic Terraform provider (`anthropics/anthropic`, in public beta), which enables a federation rule for a workspace, there are four read-only attributes, all of type String:

- `created_at` gives when the workspace was enabled for the rule.
- `created_by_actor_id` gives the tagged ID of the actor that enabled it, if known.
- `id` gives the tagged ID of the workspace.
- `workspace_name` gives the workspace display name, populated when listing and null in the enable response.

Kwame keeps these four apart from the two required arguments, `federation_rule_id` and `workspace_id`, which the team writes in the configuration.